The `ListAutoPaging` pattern in the Claude Go SDK has three steps for printing the IDs of Message Batches, which are sets of Messages API requests processed asynchronously. First, the call on `client.Messages.Batches` builds an iterator from a context and `anthropic.MessageBatchListParams`. Second, a `for iter.Next()` loop prints `iter.Current().ID` on each pass. Third, `iter.Err()` is inspected after the loop.

```go
iter := client.Messages.Batches.ListAutoPaging(ctx, anthropic.MessageBatchListParams{Limit: anthropic.Int(20)})
for iter.Next() {
    fmt.Println(iter.Current().ID)
}
if err := iter.Err(); err != nil {
    log.Fatal(err)
}
```